**An agent whose requests keep swelling**

Jonas writes a data-migration agent in Python. By the end of a job its history holds hundreds of tool results, and his loop posts all of them again to add one new message.

Message threads on the Claude API let the server hold the conversation instead. The first call sends everything as usual and creates the thread. Each later call sends only its new messages plus the ID of the previous response, and leaves out the system prompt, tools and earlier turns:

```python
first = {"system": system, "messages": history, "thread": {"type": "create"}}

later = {"messages": [new_message], "thread": {"type": "continue", "previous_message_id": previous.id}}
```

Here `previous` is the response to the call just before. The first call still uploads the full conversation, so the saving appears on later calls. A thread doesn't cache the prompt, so Jonas keeps `cache_control` on each request for prompt caching.